A developer at a customer support software vendor built an Amazon S3 bucket by hand and set its default encryption using a friendly alias for the KMS key, as her team does everywhere. When she clicks **Test setup** in the Claude Console's **Connect storage** dialog, the check fails.

The bucket is customer-owned storage for Enterprise Frontier Safeguards (beta), which keeps a workspace's Sealed Safety Data in her company's AWS account. Its default encryption must name the KMS key by the key ARN. **Test setup** rejects each of these other forms:

- An alias name
- An alias ARN
- A bare key ID

Swapping the alias name for the alias ARN would therefore fail too. She edits the bucket's default encryption to use the key ARN and runs **Test setup** again.